**Our plan was to put a log file in our Files API account and let the agent find it there by name. Does Claude Managed Agents work like that?**

No, uploading is only the first half. In Claude Managed Agents (beta, header `managed-agents-2026-04-01`), the agent reads and processes files that sit in its session's sandbox, and a file gets there in two steps:

1. Upload it through the Files API, which returns a file ID.
2. Mount it in the session as a resource whose `type` is `file` and whose `file_id` is that ID.

Your log file becomes available to the agent once the second step is done. Amazon Bedrock is the exception to this flow, because sessions there get their files without the Files API.